In planning meetings at a logistics startup, everyone says "let's use AI for that," and Malik, the backend developer, has noticed that each person means something different by it. The discussions go in circles because the team has one phrase for several kinds of working arrangement.

Malik would get a vocabulary for this from "AI Fluency: Framework and foundations," an open online course on Claude Academy. One of its learning outcomes is to distinguish three ways of engaging with AI: Automation, Augmentation, and Agency. After the course, which is listed at 4 hours, he can ask of each proposal whether it is a case of Automation, of Augmentation, or of Agency. The course teaches these three alongside its 4D framework of Delegation, Description, Discernment, and Diligence.